A monitoring script at a travel booking firm posts "workspace now monitored" whenever a workspace joins a telemetry destination's list. One day it posts that message just as the workspace's spans disappear, and the developer who wrote it needs to know why.

The meaning of these Claude Compliance API activities depends on the list type. `platform_telemetry_destination_workspace_added` means the destination starts receiving that workspace's spans when the list type is "include", and stops receiving them when it is "exclude". `platform_telemetry_destination_workspace_removed` is the reverse: with "include" the destination stops receiving the spans, and with "exclude" it receives them again unless the destination was deleted. A removal is recorded for a change to the list or because the destination was deleted.

```http
GET /v1/compliance/activities?activity_types[]=platform_telemetry_destination_workspace_added&activity_types[]=platform_telemetry_destination_workspace_removed
```

Her script has to take the list type into account before choosing its message.